**Under 3 seconds: the response-time threshold for fast slash commands**

Less than 3 seconds is the acceptable response time set for fast Claude Code slash commands, judged over five runs alongside the average and the variance. Each run's start is stamped automatically, while the tester triggers the command and notes the end time by hand:

```bash
START=$(date +%s%N)
```

The script that sets out this procedure is `test-command-performance.sh`, found in `testing-strategies.md` within the command-development skill of the plugin-dev plugin, in the anthropics/claude-plugins-official repository on GitHub.